# Myths and facts about answering Managed Agents tool calls

These five beliefs are checked against Anthropic's TypeScript reference custom tool loop for Claude Managed Agents (`client.beta.sessions`).

**Myth: Each tool runs exactly once.** The loop derives every call's state from the session's events, so it survives reconnects and restarts. A tool that was running when the process died runs again and must be safe to repeat. Build on the loop for clients that real users depend on, if a call can need approval or exceed 325 seconds.

**Myth: Only my prompt can approve a call.** The first processed `user.tool_confirmation` decides, whoever sent it, and later ones are ignored. A script that can use an API key, a Claude API access token or a self-hosted worker's cloud credentials can therefore approve its own call. Keep those out of its reach. Failing that, record the user's answer before sending it, and run an `ask` call only if the record allows it.

**Myth: Approving a custom tool takes `custom_tool_use_id`.** Confirmations use `tool_use_id` for custom, built-in and MCP calls alike, with a `result` of `"allow"` or `"deny"`. `custom_tool_use_id` belongs to `user.custom_tool_result`.

**Myth: A failed tool sends nothing.** If your `callTool` function throws, the loop still tries to send `user.custom_tool_result`, with the text `Tool failed: ${error}` and `is_error` true. Empty text is replaced: `content: [{ type: "text", text: text || "(no output)" }]`.

**Myth: Sending gives up after ten tries.** The client is made with `client.withOptions({ maxRetries: 10 })`, but the loop's `send` helper wraps `sessions.events.send` and retries without limit, every 10 seconds, on 408, 409, 429, 5xx or a missing status. It throws on abort, on 401 and 403, and on errors that aren't `Anthropic.APIError`. Any other status below 500, as for an archived session, is logged and the event dropped.